"We'll fetch them when we need them" was the plan at a film post-production house, where a recurring Claude job writes daily notes on editing progress. The developer building the production archive intended to pull everything once, after the film wrapped.

A single late pull is risky. The job is a Cowork scheduled task running in the cloud, and a user can delete a task at any time. That deletion takes with it the sessions that the task's runs started, and the Compliance API has no way to recover them. The Activity Feed gives no notice either, as it records neither deletion.

The approach that fits is a regularly scheduled export. Using a Compliance Access Key with the `read:compliance_user_data` scope, the archive reads the remote session list, retrieves the transcripts the studio must keep, and stores them. These endpoints are available only to Claude Enterprise organizations.